**Changing tools while a slow call is pending**

An agent on the Claude Messages API can withdraw a tool while one of its async calls is unfinished and still deliver that call's result later. It can also define a new custom tool partway through and answer its calls as running. The wait tool is the constraint: a request containing a running or late result gets a 400 error unless that tool is available after the final message. These mid-conversation tool changes are made with `tool_removal` and `tool_addition` blocks.